`served_version_pinned` set to `true`, together with two different version IDs, marks a plugin held at an earlier release in this excerpt from a Claude Enterprise Plugins API example, the `sales-toolkit` plugin:

```json
{
  "served_version_id": "pluginver_01Km7tL4pR9xF5sU2zV3jP6q",
  "served_version_pinned": true,
  "latest_version_id": "pluginver_01Jd5sK2nQ8wE4rT6yU1iO3p"
}
```

Members get the version identified by `served_version_id`. The one identified by `latest_version_id` is newer and is stored in the organization, but it is not being served.